# Questions gateway operators ask about Claude Code retries

**Why did system text start arriving inside user messages?**
The upstream rejected a `role: "system"` entry in the `messages` array. Claude Code moved the mid-conversation system text into user messages and retried once. If that retry succeeded, the conversation keeps the arrangement until the developer runs `/clear` or the conversation compacts.

**Why did a `cache_control` marker move while the system messages stayed?**
In that case the upstream objected only to the prompt caching marker on a mid-conversation system message. Claude Code retries once with the marker on the last `messages` entry that isn't a system message, and keeps placing it there until Claude Code exits.

**Does Claude Code recover from a rejected `strict` field?**
No. For beta tool fields other than `defer_loading`, the `400` reaches the developer, though the gateway can first receive the request again without the tool search fields. Setting `CLAUDE_CODE_DISABLE_EXPERIMENTAL_BETAS=1` stops Claude Code from sending such fields.

**What does `If other sessions work and this one keeps failing, start a new session` indicate?**
A request carrying earlier `thinking` or `redacted_thinking` blocks got a `400` or `422` that Claude Code didn't recognize. The gateway then rejected both retries, one unchanged and one without the blocks, and no further retry followed, such as the one without tool search. The line appears after the original error, and later requests include the blocks again.

**Can those two retries be switched off?**
Yes, on v2.1.334 or later, by setting `CLAUDE_CODE_DISABLE_REPLAYED_THINKING_PROBE` to `1`. One reason is a gateway that rejects requests under its own content policy. A conversation that the second retry would have rescued then fails until the developer opens a new session.